"Why did we lose those deals?" a chief revenue officer asked, and a strategy analyst was handed the question. His company's win-loss material, the record of why deals were won or lost, sat in Klue as both transcripts and reports, and he wanted to reach it from Claude.

The Klue connector in the Claude marketplace offers the same three operations, search, list and get, for each of those two kinds of material.

For transcripts:
- `klue-content_search_win_loss_transcripts`
- `klue-content_list_win_loss_transcripts`
- `klue-content_get_win_loss_transcript`

For reports:
- `klue-content_search_win_loss_reports`
- `klue-content_list_win_loss_reports`
- `klue-content_get_win_loss_report`

The search and list tools are named in the plural and the get tools in the singular. Klue's listing names analyzing win-loss patterns as one of the things the connector supports.